Two agents are described as best for simple projects, three as good for medium projects, four as the standard team size, six as fitting large projects, and eight as fitting complex multi-component projects. These five sizes are the answers offered to "How many agents should we launch?" when a user sets up a swarm interactively in Claude Code. The question carries the header "Agent count" and belongs to the launch command of the multi-agent-swarm plugin, which Anthropic's plugin-dev plugin uses as an example in its command-development skill.